**`run_workflow` has a single error return**

`run_workflow(model, raw_subtasks)` executes the Workflow tool, which fans work out to parallel subagents, in Anthropic's Python orchestration mode example for the Claude API (`claude-opus-5-6`). The boolean in its return value becomes `is_error`, and just one path sets it to true:

```python
if not subtasks:
    return "Workflow error: no usable subtasks were provided.", True
```

Every other run finishes with `return joined, False`. A subagent that raised an exception shows up within `joined` as `(subagent failed: <type>: <error>)`, and subtasks beyond `MAX_TOTAL_SUBTASKS` are reported in a note at the top of the same text.